Lucas has his connector's authorization server receiving a token that identifies the person, yet his test user never gets back to Claude with a working connection. His code stops as soon as the identity arrives.

Sign-in with Claude, in beta for remote connectors with a Verified listing, has more steps after that point. The OpenID Connect sign-in runs inside Claude's own authorization request, which is still waiting for an answer. With the ID token from `auth.claude.com`, Lucas's authorization server finds or creates the person's account, and then it shows its permission screen, where the person allows Claude to access that account.

After the person allows access, the server completes Claude's request as usual by returning its own authorization code to Claude. The person then returns to Claude with the connector connected.